solstone is an open-source personal journal platform. It has a connector for Claude, listed in the Claude marketplace at claude.com/marketplace/plugins/solstone, which lets Claude work from a user's solstone journal. The material Claude draws on through the connector is the people, projects and conversations recorded in that journal, and the journal is kept on the user's own computer.